Mei's company uses Claude through AWS, and her shell holds AWS credentials rather than an Anthropic key. A command she borrowed from a friend targets `api.anthropic.com` with a bearer token, which doesn't fit her setup. She wants to see where her organization's telemetry is exported.

On Claude Platform on AWS, List Telemetry Destinations uses a regional AWS host, SigV4 request signing and a workspace header:

```bash
curl https://aws-external-anthropic.$AWS_REGION.api.aws/v1/organizations/telemetry_destinations \
    -H 'anthropic-version: 2026-10-21' \
    --aws-sigv4 "aws:amz:$AWS_REGION:aws-external-anthropic" \
    --user "$AWS_ACCESS_KEY_ID:$AWS_SECRET_ACCESS_KEY" \
    -H "x-amz-security-token: $AWS_SESSION_TOKEN" \
    -H "anthropic-workspace-id: $ANTHROPIC_AWS_WORKSPACE_ID"
```

The region appears twice, in the hostname and in the `--aws-sigv4` value. Mei's access key pair goes in `--user`, her session token in `x-amz-security-token`, and her workspace ID in `anthropic-workspace-id`. The path remains `/v1/organizations/telemetry_destinations`.